**Q: I inherited a huge backlog. Has anyone described using agents to dig out of one?**

Anthropic's article "Building effective human-agent teams" (June 24, 2026) describes an Anthropic engineering leader who took on a new team with a big backlog. One set of agents read all the items, figured out whether anyone was working on them, and assigned a complexity score to anything unowned. A second set filtered the list to medium- and low-complexity items and created code changes. Humans at first reviewed every decision an agent made and marked those requiring human input. They then taught the agents to surface such decisions to humans directly, so that hard tradeoffs always had a human in the loop.